`user.custom_tool_result` is your response to a custom tool call in Claude Managed Agents (beta). The call reaches you as `agent.custom_tool_use`, meaning the agent called one of your custom tools, and you send the result if that call is allowed. A different user event, `user.tool_confirmation`, approves or denies a call when a permission policy requires confirmation. It covers agent tool calls, MCP tool calls and custom tool calls.